A two-year-old music-licensing marketplace once used Anthropic's safeguards program just for its staff, and it now wants to extend it to the record labels whose requests it sends to Claude. The CTO assumes that the earlier access carries over.

Claude Platform calls for a check here. When an organization has Enterprise Frontier Safeguards (EFS) only for its own use, or had it that way at any earlier time, the company has its Anthropic account team confirm that it can offer EFS to customers. This is one of the cases to check in step 2 of setup, before going on to connect a bucket or create a workspace.

The marketplace has no account team, so its route is the Anthropic sales team at claude.com/contact-sales.